**`name` and `data` on `$.session.append` rows**

`$.session.append` lets a mod (plugin code extending Claude Code) add rows to a session. Claude Code 2.1.333 (November 30, 2026) added `name` and `data` to those rows, and a named row may have no content. Named rows are read back like this:

```
$.session.messages({ name })
```

For drawing, the terminal raises `ui.render` at the row's name. Where no mod draws the row, the terminal shows one dim line of its text.